A hospitality group runs several brands as linked Claude Enterprise organizations. Its developer wants a per-brand feed of desktop conversations with Claude and goes looking for a query parameter that names the brand or the employee.

None exists on the Compliance API's local session list. `GET /v1/compliance/apps/sessions/local` covers every linked organization that the Compliance Access Key can read, and, in contrast to the remote session list, it accepts no organization or user filters. It also returns metadata alone; transcript content comes from `GET /v1/compliance/apps/sessions/local/{session_id}/messages`.

The workable approach is to narrow by time with filters such as `created_at.gte` and `created_at.lt`, then sort the returned sessions in her own code using `organization_uuid` and `user.id`. Transcripts need fetching only for the sessions that survive that step.